A developer adapting Anthropic's teacher skills for a chemistry program expects the same lookups for sub-skills and prerequisite standards that math lessons use, and is surprised to find them missing. In the `k12-lesson-plan-creation` skill, the Science sequence lists three available Learning Commons Knowledge Graph tools: `find_standard_statement` to resolve the standard, `find_curriculum_lessons` to find a matching curriculum lesson, and `find_materials_for_lesson` to fetch that lesson's materials. The two math-style tools are left out on purpose. According to the skill, `find_learning_components_from_standard` and `find_standards_progression_from_standard` do not return data for science standards, so it tells Claude not to call them. The three Science calls are made in sequence before drafting whenever the Knowledge Graph is connected.